**How to add a "Connect Claude" form for logged-in users**

With Sign in with Claude (beta), a user who is already logged in to your product can add Claude as a login method. The risk is that the browser was tricked into the wrong account, for instance by an emailed sign-in link. Linking then would send the user's later sign-ins to that account. The flow changes as follows.

**Build the form.** Use a `POST` form, not a link. Protect it against cross-site request forgery (CSRF) with a token tied to the session, display the account's verified email address so the user can tell which account it is, and stop other sites from framing it. Include the account's ID. The field names and path here are your own:

```html
<form method="POST" action="/settings/connect-claude">
  <p>Add Claude to ana@example.com</p>
  <input type="hidden" name="csrf_token" value="SESSION_TOKEN">
  <input type="hidden" name="account_id" value="ACCOUNT_ID">
  <button>Continue</button>
</form>
```

**Handle the submission.** Go on only when the submitted ID equals the account logged in to this browser's session. Save the session's account ID on your server alongside `state`, `nonce`, and the code verifier.

**Redirect.** Answer with status 302 or 303, since a 307 forwards the form's contents. A Content Security Policy with a `form-action` directive needs `https://auth.claude.com` added to it.

**Recheck on the callback.** Before exchanging the code, confirm that the saved account is still the logged-in one. If it isn't, or nobody is logged in, redirect to an error page and leave the code unexchanged.

**Link and clean up.** Skip the email lookup and store the ID token's `sub` claim on that account, or show an error if another account has it. Then delete the four saved values so they can't be reused.